A `ConfigChange` hook in Claude Code can block the settings or skill reload that follows a configuration file change. It does so by exiting with code 2 or by returning `decision` as a top-level JSON field; leaving `decision` out allows the reload.

```json
{
  "decision": "block",
  "reason": "Configuration changes to project settings require admin approval"
}
```

Blocking is ignored for `policy_settings` changes, which come from managed settings files. A block only skips the reload. To discard a settings change, undo it on disk and restart each running session.